**Worked example: a CI job with the QuickDesign CLI**

A team wants an automated job that looks up a brand's active ads and then produces a product image with the QuickDesign CLI (`@quickdesign/cli`). No browser is available, so the job authenticates with a Supabase JWT.

**Step 1: supply the token.** The job can place `QUICKDESIGN_TOKEN=<supabase-jwt>` before a command, run `quickdesign login --token <supabase-jwt>`, or pipe the token in. This team pipes it:

```bash
cat my-token.txt | quickdesign login --token-stdin
```

If the runner also sets `QUICKDESIGN_TOKEN`, that value takes precedence over the token stored in `auth.json`. Requests go to `https://app.quickdesign.io` unless `QUICKDESIGN_BASE_URL` points elsewhere.

**Step 2: query Spy Brands.** The `spy` commands read QuickDesign's competitor ad library. The job searches for the brand, then lists its ads by ID:

```bash
quickdesign spy brands --search "Kizik" --human
quickdesign spy brand-ads <brand-id> --status active --sort most_impressions --limit 5
```

`spy search <query>` is an alias for brand search, and `spy brand <brandId>` fetches a single brand. Wider views come from `spy best-ads` (top ads across brands), `spy trending` and `spy for-you`, a personalized feed that requires authentication.

**Step 3: generate the image.** `image generate` starts an asynchronous job. Adding `--wait` polls it, and `-o` saves the file:

```bash
quickdesign image generate \
  --prompt "studio photo of a silver bracelet on white background" \
  --model nano-banana-2 --wait -o ./bracelet.jpg
```

**Step 4: pick up an earlier job.** Had the job been started without `--wait`, `image status <requestId>` would check it once, `image wait <requestId>` would resume polling and optionally download, and `image result <requestId>` would fetch the finished output. `image history` lists past jobs, and `image models` shows which models are available.